# Glossary: the JWT fields that Workload Identity Federation inspects

In Workload Identity Federation (WIF), a workload presents a JWT from its identity provider and receives a short-lived Anthropic access token if a federation rule accepts it. These entries describe how Anthropic treats each part of that JWT.

**`kid` (header).** The key ID. It must name a key in the issuer's JSON Web Key Set (JWKS), and a token that omits it is refused.

**Signing algorithm.** Only the asymmetric RSA and ECDSA families pass: RS256, RS384, RS512, PS256, PS384, PS512, ES256, ES384 and ES512. `none`, `HS256`, `HS384` and `HS512` fail.

**`sub`.** The subject. A rule's `subject_prefix` matcher compares against it, case-sensitively. Despite the name, the comparison is exact unless the value ends in `*`, in which case `sub` must begin with whatever precedes the `*`.

**`aud`.** The audience. A rule's `audience` matcher looks for one exact string. If `aud` is an array, a single element that matches exactly is enough.

**Other top-level claims.** A rule's `claims` matcher maps claim names to required string values, and each named claim must equal its value exactly.

**`iat` and `exp`.** The issue and expiry times. `iat` cannot be in the future and `exp` must be. The gap between them cannot exceed the issuer's maximum lifetime, which is 1 hour by default and can be changed for each issuer in the Claude Console. A 30-second leeway for clock skew applies to `exp`, `nbf` and `iat`.

**`jti`.** While the issuer's `check_jti` field is on, as it is by default, an assertion with a `jti` can be exchanged once per issuer, and a second attempt with the same value is rejected as a replay. Assertions without `jti` fall outside this check.